# Worked example: the sample KMS key policy for CMEK on Claude Platform on AWS

A customer-managed encryption key (CMEK) on Claude Platform on AWS is an AWS KMS key whose policy lets the service principal `aws-external-anthropic.amazonaws.com` use it. Take that name only from Anthropic's published documentation, never from an email or chat message. The sample policy is:

```json
{
  "Version": "2012-10-17",
  "Statement": [
    {
      "Sid": "AccountRootAdmin",
      "Effect": "Allow",
      "Principal": {
        "AWS": "arn:aws:iam::<AWS_ACCOUNT_ID>:root"
      },
      "Action": "kms:*",
      "Resource": "*"
    },
    {
      "Sid": "AllowClaudePlatformOnAWSCrypto",
      "Effect": "Allow",
      "Principal": {
        "Service": "aws-external-anthropic.amazonaws.com"
      },
      "Action": ["kms:Encrypt", "kms:Decrypt", "kms:GenerateDataKey"],
      "Resource": "*",
      "Condition": {
        "StringEquals": {
          "kms:EncryptionContext:anthropic:compartment_uuid": ["<COMPARTMENT_UUID>"]
        },
        "ArnLike": {
          "aws:SourceArn": "arn:aws:aws-external-anthropic:*:<AWS_ACCOUNT_ID>:workspace/*"
        }
      }
    },
    {
      "Sid": "AllowClaudePlatformOnAWSDescribe",
      "Effect": "Allow",
      "Principal": {
        "Service": "aws-external-anthropic.amazonaws.com"
      },
      "Action": "kms:DescribeKey",
      "Resource": "*",
      "Condition": {
        "ArnLike": {
          "aws:SourceArn": "arn:aws:aws-external-anthropic:*:<AWS_ACCOUNT_ID>:workspace/*"
        }
      }
    }
  ]
}
```

The first statement gives the account root `kms:*`. The second allows the service principal to encrypt, decrypt, and generate data keys under two conditions, `StringEquals` on the compartment and `ArnLike` on the source ARN. The third allows `kms:DescribeKey` and carries the `ArnLike` condition alone.

Two placeholders need values. `<AWS_ACCOUNT_ID>` appears three times, and each occurrence becomes the ID of the AWS account that hosts your organization. `<COMPARTMENT_UUID>` appears once and becomes the workspace's compartment ID.

To get the compartment ID, open the Data retention page in the Claude Console, choose the workspace in the dropdown menu at the top, and copy **Compartment ID** under **Encryption key**. The Get Workspace endpoint returns the same value in the `compartment_id` field.